**Planning our upgrade window for self-hosted Claude Managed Agents. Which exposed-secret cleanups can I finish ahead of time instead of on the night?**

Three cases can be fixed before you upgrade:

1. You gave `cma-server-admin` an environment key in place of an ID, so the key might be in the server log.
2. Your own worker has the server API key in an environment variable, where agents can read it.
3. Your own workers use the `srt` sandboxing script, which could let sandbox code read the environment key.

Don't skip these on the theory that the new version makes them harmless. Upgrading invalidates nothing: a secret that an earlier release exposed stays valid until you replace it yourself.